The CTO of a small logistics startup is deciding whether to let two engineers spend time on the Model Context Protocol (MCP) project. He has two worries: that a single company could dominate it, and that a handful of senior people would become a bottleneck.

Both concerns appear in SEP-2148, "MCP Contributor Ladder", created on 2026-01-15. On the first, it stated that with multiple organizations contributing, the project needs mechanisms to prevent organizational capture while welcoming participation from outside Anthropic. On the second, it acknowledged that the bandwidth of Core Maintainers, the role providing technical leadership, is limited. Its remedy was to delegate authority through clear scope definitions to Maintainers, who steward an area, and to Working Group and Interest Group Leads, so that the project can scale.

SEP-2148 has Final status and is a historical record of the accepted design; later changes are not included.